**Q: We already run everything in AWS Step Functions. If we put MCP in front, does the agent have to keep asking whether an execution finished?**

SEP-1686, the Model Context Protocol Tasks proposal created 2025-10-20, was designed to avoid that. It noted that AWS Step Functions, Workflows for Google Cloud and CI/CD platforms already maintain execution state, logs and results. Its aim was to let MCP servers expose those systems' existing APIs through thin MCP wrappers, without pushing the responsibility of polling to a fallible agent.

The mechanism is a task: a request wrapped so that the requester can poll its state and fetch the result later. SEP-1686 is a historical record of the experimental tasks feature in the `2025-11-25` specification; later protocol changes are not reflected in it.